Provisioning rules in Claude for Government route directory groups to organizations. The groups are the ones that directory sync (SCIM provisioning) brings in from the agency's identity provider. The first rule that matches wins, so order matters: an administrator should add the narrower group first. A rule for a broader group that comes earlier would match those people before the narrower rule is reached.